**Briefing: reading a FACT CHECK REPORT**

*What it is.* FACT CHECK REPORT is the title of the output template in the `/fact-check` command, one of the slash commands of the multi-agent research system in Anthropic's claude-agent-sdk-demos repository. The template fixes the layout of Claude's answer when a user submits a claim for checking.

*The header.* Three fields come first. Claim repeats the original claim. Verdict takes one of five values: TRUE, FALSE, PARTIALLY TRUE, MISLEADING or UNVERIFIABLE. Confidence is HIGH, MEDIUM or LOW.

*The body.* Four sections follow the header, in this order:

- SUMMARY states the finding in 1-2 sentences.
- DETAILED ANALYSIS breaks the result down component by component, a component being one verifiable part of the claim.
- KEY SOURCES lists the primary sources used.
- IMPORTANT CONTEXT supplies any context needed to understand the matter fully.

*How sources are judged.* The command includes a step named source quality evaluation, which has Claude rate sources on four criteria. Authority concerns the expertise of a source, and recency concerns how current it is. Objectivity refers to potential bias. Corroboration asks whether multiple sources agree.

*The stance requested.* Directly after the template, the prompt closes by telling Claude to be rigorous and objective and to acknowledge uncertainty where it exists. The template has places where uncertainty can be shown, including the UNVERIFIABLE verdict and the LOW confidence level.